**Q: Space is freed after an agent's command filled Docker's disk. How do I get self-hosted Claude Managed Agents going again, and am I done after that?**

From the Compose directory, in a terminal where you've unset `ANTHROPIC_BASE_URL`, `ANTHROPIC_API_KEY` and `ANTHROPIC_AUTH_TOKEN` and exported `COMPOSE_FILE` or `COMPOSE_PROJECT_NAME` if your stack needs them, restart PostgreSQL and then start the stack:

```bash
docker compose restart postgres
docker compose up -d
```

There is more to do afterward. The agent's command that filled the disk can run again, so interrupt that session immediately. Once it's interrupted, free additional disk space.